**With parallel subagents on the Claude API, where does the time get saved? Every step?**

Not every step. The Claude Cookbook's latency demo (November 2026) timed two stages of an insurance claim decision, with all requests at low effort. Gathering three lookup answers took 6.8 seconds when Opus 5.5 answered them one after another, and 1.5 seconds when three Haiku 5.5 subagents answered them, because those requests ran in parallel on a faster model. The final decision by the Opus 5.5 orchestrator was slower with subagents: 4.2 seconds against 3.1 seconds without. The gain in the lookup stage outweighed that, and the median total fell from 9.5 to 5.7 seconds. Results may vary between runs as service conditions change.